An application that starts receiving 400 errors from the Claude Messages API after a colleague switched off an encryption key should look at the error's code. In a workspace protected by a customer-managed encryption key (CMEK), requests made while that key is disabled are answered with a 400 error whose code is `cmek_key_disabled`. Re-enabling the key brings back access to the protected data, but the requests that already failed aren't retried.